**Scheduling the automated debugging workflow**

The automated debugging workflow with Claude is a GitHub Action that runs automatically every day, fetches recent CloudWatch logs and has Claude attempt fixes for the errors it finds. When choosing the time of day for that run, consider off-peak hours. This is a suggestion to weigh during setup rather than a requirement for the workflow to function.